**Q: Does Anthropic's bio-research plugin have anything on merging single-cell RNA-seq datasets that came from different batches?**

It does. The bio-research plugin, which lives in Anthropic's GitHub repository `anthropics/knowledge-work-plugins`, includes a scvi-tools skill, and one of that skill's reference files is `bio-research/skills/scvi-tools/references/scrna_integration.md`. That file covers batch correction and dataset integration for single-cell RNA-seq (scRNA-seq) data using two models. The first, scVI, is unsupervised and works without cell type labels. The second, scANVI, is semi-supervised, meaning that it uses cell type labels during training. The reference gives a step-by-step workflow for each model and shows how to compare the integration results visually.